Couples email a wedding venue in loose language ("the second Saturday in June next year"), and the venue's scheduling tool has Claude convert each request into a calendar date. To test it, the developer plans to have a second model read every answer and decide whether it seems right.

Each test email has one known correct date, so ordinary code can do the grading. In an eval of a Claude app (input examples, a runner that executes the app on them, and a grader for each output), a programmatic check is preferable wherever one exists:

```python
def grade(output_date, expected_date):
    return output_date == expected_date
```

An LLM judge, meaning a model that scores another model's output, is convenient and usually reasonable. It can also be gamed, and it can fixate on surface features of an answer. A direct comparison of dates ignores how polished the answer looks.